Rafael's Model Context Protocol (MCP) server for a library catalog occasionally hits an unforeseen exception partway through handling a well-formed request. His catch-all handler currently reports that the parameters were bad, which sends client developers hunting for mistakes they did not make.

The fitting error in MCP 2026-07-28 is `InternalError`, which uses JSON-RPC code `-32603`. It indicates that an internal error occurred on the receiver, the side handling the request, and it is returned when the receiver meets an unexpected condition that prevents it from fulfilling the request.

```json
{ "code": -32603, "message": "Internal error" }
```

Rafael switches his catch-all handler to this code. The `message` SHOULD stay a concise single sentence, and he can add further detail in the optional `data` member. Code `-32602` remains for parameters that are invalid or malformed.